**I stepped away for a while, came back, and Claude Desktop wanted me to log in again. We're on Claude for Government. Is this a bug?**

That is expected behavior. In Claude for Government, your session in the app ends after a period of inactivity, and Claude Desktop then asks you to sign in again. Your agency sets the length of that period, so how long you can be idle depends on your agency's choice. To resume, select the **Sign in again** button and finish signing in through the browser that opens. The app reconnects afterward, and your chats stay on your computer.